**Q: Claude seems hung in our Slack thread. How do I reset it, and can anyone who sees the thread do that?**

Claude Tag has a command for this:

```text
@Claude !restart
```

It suits a stuck session, and also one holding context you don't want the next reply built on. Claude archives the current session and replaces it with a fresh one, then confirms when the replacement is ready. If the restart can't finish, Claude says so, and you can send `!restart` again.

Not everyone can run it. Restarting takes the same access as messaging that session directly, so a person who can only observe the thread can't restart it. Send the command alone, since added words make it an ordinary prompt.